# How to send a one-turn reminder in the Claude API without invalidating earlier thinking

This procedure applies to Claude models with preserved thinking: Claude Fable 5.2, Claude Mythos 5.2, Claude Fable 5.1, Claude Mythos 5.1, Opus 5.5+, Sonnet 5.5+ and Claude Haiku 5.5. On these models, each `thinking` block's `signature` records the system prompt, tools and messages that came before the block. Editing any of them later costs the reasoning after the edit or fails the request. A reminder that is injected for one turn and then stripped out is such an edit, so use a turn-scoped system message instead.

**1. Enable the beta.** Turn-scoped messages require `mid-conversation-system-clear-at-2026-08-21`.

**2. Build the message.** The `clear_at` field limits it to a single turn:

```json
{"role": "system", "clear_at": "next_user_message", "content": "Run the tests before reporting success."}
```

Only `text` content is allowed in a turn-scoped message.

**3. Append it after the `tool_result` message it concerns.** A mid-conversation `role: "system"` message has two legal positions: after a user message, or after an assistant message that ends in a server-tool result. A message of `tool_result` blocks is a user message, so it qualifies. Any other position returns a 400. That 400 is about placement and is not a failure of the thinking check.

**4. Move the cache breakpoint.** A turn-scoped message takes no `cache_control` marker, the field that sets a prompt-cache breakpoint. Put the breakpoint on the user turn just before the reminder.

**5. Check the frequency on Sonnet 5.5.** If your agent loop targets Sonnet 5.5, do not send a reminder after every tool result. The restriction covers every form of reminder, so switching from a `clear_at` message to ordinary text does not get around it.